**Claude Haiku 5.5 figures from the 101,000-token cache test**

Claude Haiku 5.5 was priced at its long context prices in Anthropic's October 2026 prompt cache test on the Messages API, because its requests exceeded 100,000 prompt tokens. For the prompt side of one request at list prices, reading the cached conversation cost $0.005 USD, a top-level effort change cost $0.052 USD, and a system prompt edit cost $0.063 USD. That edit was accepted in the test, though on the Claude API it can get a 400 error when an earlier thinking block is sent back.